**Worked Example: Reviewing a Second Location with MakeBox for GoHighLevel**

Consider someone at an agency who has added MakeBox for GoHighLevel from the Claude marketplace. The plugin connects the GoHighLevel CRM (customer relationship management system) to Claude through MakeBox MCP, and its listing names contacts, conversations, SMS, appointments, pipelines and supported workflows as the things it can work with. In this illustration the user has been working in one GoHighLevel location and wants to look over the appointments and pipeline of another. The listed components map onto the task as follows.

1. **Changing location.** The skill for this step is `makebox-ghl-agency`. It can switch among GoHighLevel locations as long as they are permitted ones, and it also inspects agency-level resources that are authorized.

2. **Reviewing the schedule and sales.** In an authorized location, `makebox-ghl-calendar-sales` reviews calendars, appointments, sales opportunities and pipelines. Both of the user's subjects fall within that list.

3. **Finding a tool.** Suppose the user then asks about a further GoHighLevel capability. The `makebox-ghl-api` skill searches for it in the MakeBox MCP catalog and selects a registered tool, taking the schema and restrictions that are current for that tool.

4. **Handling the location as a whole.** For broader work there is `makebox-crm-operator`, described as investigating or operating an authorized GoHighLevel location. It relies on MakeBox MCP and on the relevant skills bundled with the plugin.

Permission is a stated condition through most of this sequence: the switch is limited to permitted locations, and both the review and the work of `makebox-crm-operator` take place in an authorized one.